**The check before looping over `content.citations`**

The expression `hasattr(content, "citations") and content.citations` is the guard that the Claude Cookbook's Python code applies before it reads citations from a Claude API response block. It is needed because some text blocks in a citation-enabled response have no citations. The code first confirms that the block is text, then tests for a non-empty list, and only then loops:

```python
for content in response.content:
    if content.type == "text":
        if hasattr(content, "citations") and content.citations:
            for citation in content.citations:
                print(citation.cited_text)
```